**Worked Example: A Corporate Development Tear Sheet with the S&P Global Plugin**

This example follows one request through the S&P Global plugin for Claude, which its Claude Marketplace listing says is built for financial professionals who need institutional-grade research and analysis.

*The request.* The listing offers this prompt as an example of generating a company tear sheet on demand:

"Make a corporate development tear sheet on BNY Mellon"

*The matching skill.* The plugin ships with three skills: earnings-preview-single, funding-digest and tear-sheet. A request like this one fits tear-sheet, whose description says to use it whenever a user asks for a tear sheet, a company one-pager or a company profile. The prompt names a tear sheet outright, and asking for a one-pager or profile of BNY Mellon would fall under the same description.

*The data path.* The tear-sheet skill generates professional company tear sheets from S&P Capital IQ data, which it reaches via the Kensho LLM-ready API MCP server. Alongside its skills, the plugin includes a connector named Spglobal that connects to kfinance.kensho.com.

*The result.* According to the listing, the BNY Mellon prompt yields a cleanly formatted document, sourced from S&P Capital IQ, with four kinds of content:

1. Financials
2. Peer comps, meaning comparisons with peer companies
3. Fit analysis
4. Integration considerations